Customize > Skills is the starting point for Claude Skills, which are packaged approaches that Claude applies when a task matches. After opening it, the user adds a pre-built skill from Discover. Skills come with the Free, Pro, Max, Ultra, Team and Enterprise plans, and they require Code execution and file creation to be turned on.